One sample region in the prompt became three in the reply. Anthropic's sales-report example shows Claude returning APAC, EMEA and Americas, each with the `<name>`, `<revenue>` and `<growth>` children of this template block:

```xml
<regional_performance>
    <region>
        <name>Region Name</name>
        <revenue>$0.00</revenue>
        <growth>0.0%</growth>
    </region>
    ...
</regional_performance>
```

Products and action items likewise came back three apiece in their samples' structure. The marker for repetition in the XML template is the `...` placed after `<region>`, `<product>` and `<item>`.